**Metric names in my hillclimb report legend end in "..." Why?**

They are too long for the legend, which has limited width and truncates longer text with an ellipsis. In the hillclimb/v2 `state.json` schema, the display name of a `Metric` (one grading criterion) is its optional `label`, and you should keep that to 14 characters or fewer. When you omit `label`, it defaults to the metric's `id`, so a long `id` runs into the same limit. The fix is to leave the `id` alone, since it is the key used in `scores{}`, and add a short label:

```json
{ "id": "citation_accuracy", "label": "Citations", "kind": "binary" }
```

Here the 17-character `id` would be cut off, while the 9-character `label` fits.